**Claude Security plugin: where vulnerability reports go**

The security policy of the Claude Security plugin for Claude Code directs security issues in the plugin to Anthropic's responsible disclosure program, and it says to report them privately. The current reporting channel and the safe-harbor terms are published at https://www.anthropic.com/responsible-disclosure-policy. Although the plugin lives in the public GitHub repository anthropics/claude-plugins-official, the policy says not to open a public GitHub issue for a security report.